**Q: New to agent security. What are the basic pieces of defending an AI agent?**

Anthropic's enterprise guide to securing coding agents (November 23, 2026), written about scaling Claude Code, describes three components. One is the model itself, which is probabilistic. Another is the environment around the model, which sets a hard ceiling. The third is a set of external checks, applied both to the inputs coming in and to the actions going out.

The guide says that as agents do more, technical and security leaders must mitigate risks like prompt injection and privilege abuse with layered controls. The examples it gives of such controls are checked permissions and bounded environments.